# Glossary: Core Terms of Prompt Caching in the Claude API

**Rendered prompt.** The sequence that the Claude API assembles from a request. Its order is `tools`, then `system`, then `messages`. Prompt caching matches against this rendered sequence.

**Breakpoint.** A position in the rendered prompt up to which content is cached. A developer creates one by attaching `"cache_control": {"type": "ephemeral"}` to a content block, for example a text block in `system` or a block inside a message:

```json
{"type": "text", "text": "<stable instructions>", "cache_control": {"type": "ephemeral"}}
```

**Prefix.** Everything in the rendered prompt from its start up to a given breakpoint.

**Cache key.** A value derived from the exact bytes of the prefix.

**Prefix match.** The single rule from which the rest of prompt caching follows: a change anywhere in the prefix invalidates everything after it. If two requests differ by one byte at position N, each breakpoint located at N or beyond is invalidated.

**Stability class.** A label for how often an input to the prompt changes. There are four: never, per session, per turn and per request. A prompt laid out for caching follows that sequence, so that stable material physically comes before volatile material.

**Per-turn content.** Material that is different on each turn of a conversation. Its place is the end of the prompt, past the final breakpoint.

**Per-request content.** Values such as timestamps, UUIDs and random IDs. They are either eliminated or moved to the very end.

**Silent invalidator.** Something in the prompt-building code that alters the prefix and so defeats the cache, such as a JSON key that serializes in a new position.